Hana co-owns a translation agency. After an AI review of a vendor contract, she has two questions: can she rely on it as a legal opinion, and is there a marked-up file to send the vendor?

The SaaS example for the contract-review skill in Anthropic's Small Business plugin answers both at its end. The review closes with the disclaimer "This is not legal advice. For binding decisions, consult an attorney." For a binding decision, Hana should take the contract to an attorney.

The example then reports exporting a redlined DOCX, a Word document with the suggested changes marked in tracked-changes format. The file name follows the pattern contract-review-redline-[date].docx, and in the example it is:

```
contract-review-redline-2026-05-01.docx
```